Aisha moved her nightly dependency check off her laptop so that it runs while the lid is closed. Now she wonders which sites the job can reach, where its variables come from, and how its setup happens.

Her job is a Claude Code cloud scheduled task, a saved prompt with repositories and connectors that runs automatically. The feature is in research preview and is available on Pro, Max, Ultra, Team, and Enterprise plans. Each scheduled task uses a cloud environment, and that environment controls three things: network access, environment variables, and setup scripts.

The task inherits the environment's network policy on every run, so the environment is the place to look when a run can't reach a host. Aisha finds it by editing the task at claude.ai/code/routines and looking for **Cloud environment**, below **Trigger** or under **Advanced settings > General**.